**Q: If a QuickBooks aging report is limited to the top few customers, am I right that the summary total only covers those customers, with no warning?**

Yes. That is Trap 1 in the QuickBooks report traps file of Anthropic's Small Business plugin (`small-business/shared/quickbooks-report-traps.md`). Aging reports must be constrained, for example with `top_n`, or they overflow the output limit. On a constrained call, however, the `summary` block is computed over only the rows that came back.

The summary is not labelled as partial, and nothing in the response says it was truncated. As the file puts it, a constrained call "reports its own subset as the whole book," so a field such as `summary.totalReceivables` looks like a full total when it is not.